**Is a personal Microsoft account read-only in Claude? I'd like it to email a PDF for me.**

It isn't read-only, but the PDF won't go out: write tools, which let Claude take actions, don't currently support attachments, so Claude can't send, forward, or draft emails with them. With a personal account (Free, Pro, Max, and Ultra plans), write tools are on unless you turn them off under Tool permissions. Claude can:

- draft, send, and organize email, including managing categories and moving messages to Deleted Items
- create, update, and delete calendar events and send invitations
- create, update, rename, move, and delete OneDrive files, with deleted files going to the recycle bin

Per-user limits apply to these Microsoft 365 write tools.